**Does my MCP server always get a `traceparent` from the Claude API, or do I have to send one myself first? We use both Messages and Managed Agents.**

You don't have to send one. The Claude API passes the W3C `traceparent`, which identifies the trace and parent span, to your MCP server in either of two cases: your request has a `traceparent` header, or an OpenTelemetry destination (an OTLP endpoint you configured to receive API spans) receives that request's spans.

Both of your setups are covered, since this works for servers connected with the Messages API's MCP connector and with the Managed Agents MCP connector. The value arrives in `params._meta` of requests such as `tools/call`.